**Confirming a custom tool call before it runs**

Some calls to a Managed Agents custom tool need an answer from the client before anything runs. That answer is `user.tool_confirmation`, and it names the event id. Only if the client allowed the call does it go on to run the tool, after which it sends `user.custom_tool_result` for that same id. For tools declared under `tools.custom` in the `anthropic_beta_agent` resource of the Anthropic Terraform provider, this order of steps applies when the server's permission decision is ask.